A landscaping contractor named Tom wants quick answers about profit, sales, the money customers owe him and the money he owes. He would be glad to get them through Claude, but he worries that an assistant connected to his accounts might alter a figure his bookkeeper has already entered.

MYOB MCP, offered through the MYOB listing in the Claude plugin marketplace, is described there as a fast, read-only view of a user's MYOB Business numbers. Read-only means that it displays the figures and does not change them, which answers Tom's concern. According to the listing, the view reaches from profit and loss to sales, receivables (amounts owed to the business) and payables (amounts the business owes). Results come as plain-language summaries and clear tables.

Tom can start from the "Add to Claude" link on the MYOB listing. The feature is currently in beta.